Review tools, issue trackers, and other project CLIs print IDs during a Claude Code session, and those IDs can become links you click. Claude Code checks your regexes against the output of a turn, which covers Claude's replies as well as tool results such as file contents and fetched pages. A match is shown as a clickable badge in the footer under the input box. The key that configures this is `footerLinksRegexes`.